**Why token use rises after choosing a style**

Higher token counts in a Claude Code session can come from the selected output style. More input tokens are expected, since the style's instructions are added to what Claude receives; once the first request of the session has been made, prompt caching reduces this. More output tokens appear with the two built-in styles whose responses deliberately run longer than Default's, both of which add `Insight` blocks explaining code choices. Those two are Explanatory and Learning.